`known-systems.md` is a reference file in the `custom-connector` skill of the Claude for Manufacturing plugin, found in the anthropics/claude-plugins-official repository. It holds the setup steps for the plugin's four supported connectors: Microsoft 365, Oracle NetSuite, Infor M3 and Autodesk Fusion. The file instructs the `onboarding`, `custom-connector`, `design-space-explore` and `rfq-to-quote` skills, along with any answer to "which systems can you reach", to quote the relevant table row exactly. The same text also appears in the plugin's README.